**I added my MCP server to the Claude for Desktop config, but it doesn't appear in the app. What should I look at?**

Work through three checks:

1. Inspect the syntax of `claude_desktop_config.json`, the file where servers are listed under the `mcpServers` key.
2. Confirm that the path to your project is absolute, not relative.
3. Restart Claude for Desktop completely. Closing the window isn't enough: the application must be fully quit, or configuration changes won't take effect.

This macOS/Linux entry for a weather server built as a JAR shows an absolute path:

```json
{
  "mcpServers": {
    "weather": {
      "command": "java",
      "args": [
        "-jar",
        "/ABSOLUTE/PATH/TO/PARENT/FOLDER/weather/build/libs/weather-all.jar"
      ]
    }
  }
}
```